**Q: Google Cloud has two Claude offerings. Does it matter which one I'm on for schema-following output?**

Not for this feature's status. Structured outputs, which make Claude's response follow a JSON schema that you send with the request, are stable on Claude Models on Google Cloud (Anthropic managed) and on Claude Models on Google Cloud (Google managed). If you also deploy through Microsoft Foundry, structured outputs have stable status there too. Use a model that supports the feature, for example `claude-sonnet-5-6` or `claude-opus-5-6`, when you want Claude's answer in the format of an API response.